**Can the existing Claude API client be reused for Bedrock attribution?**

No. Attributing Amazon Bedrock requests to end customers depends on the user profile ID arriving in the request body. A client built for the Claude API sends it in a header, `anthropic-user-profile-id`, which Bedrock ignores, so the requests go unattributed and an error can't be relied on to flag it. For Claude in Amazon Bedrock, switch to the client that writes the ID into the body for you: the latest SDK client for `bedrock-mantle`.